**My C# worker for self-hosted Claude Managed Agents could drop each work item's `Secret` onto a volume that all sandboxes mount, and each one picks up its own. Any problem?**

Yes, a shared volume is one of the places that value must never go. `Secret` (the name in C# and Go; it is `secret` elsewhere) is a per-session credential that a claimed work item can carry. The worker uses it in place of the environment service key, and it is what memory store access requires.

For self-hosted sandboxes, which are in beta, follow three rules. Pass the `Secret` only into the sandbox that serves that particular session. Keep it out of images and shared volumes. Never write it to logs. Rework your design so each sandbox receives just its own session's value.